A coworking chain has 1,000 sublease agreements in its archive, each around 300,000 characters, and the finance lead asks what a one-time summarization run on the Claude API would cost.

Anthropic has estimated a job of this shape, assuming 108,000 input tokens per agreement:

| | Claude Opus 5.5 | Claude Haiku 5.5 |
| --- | --- | --- |
| Input, 1,000 agreements | $432.00 USD | $54.00 USD |
| Output, 1,000 summaries | $124.00 USD | $7.75 USD |
| Total | $556.00 USD | $61.75 USD |

The Claude Haiku 5.5 figures use its long-prompt prices, the higher rates for prompts over 100,000 tokens, since every agreement here crosses that line. If the chain chooses Claude Opus 5.6, the Claude Opus 5.5 column works as a guide: prices match, though token counts can differ. Output length changes between documents and runs, so the real bill might differ from these totals.